The test suite for a code-review bot is flaky. Each test runs an agent, waits for it to finish and tidies up at once. Most runs pass, but some fail with a 400 reading "cannot delete/archive while running," even though the agent had just reported that it was done.

This is a timing race in Claude Managed Agents. The session's SSE (server-sent events) stream emits `session.status_idle` slightly before the session's queryable status reflects it. A client that breaks on idle and immediately calls `sessions.delete()` or `sessions.archive()` sometimes arrives while the status still reads `running`, so the error is intermittent.

Before cleanup, the tests should poll the status. In the TypeScript SDK (beta namespace), that means calling `client.beta.sessions.retrieve(session.id)` until `status !== 'running'`, for example up to 10 times, 200 ms apart. A session still running after that should be left to settle or escalated.